A corporate or M&A lawyer choosing among Anthropic's Claude for Legal plugins is directed by the QUICKSTART.md to install `corporate-legal` and to use `/corporate-legal:diligence-issue-extraction` as the first command. For someone whose work is commercial or contracts law, the starting command is `/commercial-legal:review`, from the `commercial-legal` plugin. A privacy lawyer or data protection officer (DPO) begins with `/privacy-legal:use-case-triage`, which comes with `privacy-legal`.